Shopify CTO Mikhail Parakhin has a rule for spending on AI, which he gave on Office Hours with Boris Cherny, a claude.com interview series. The rule is to save money on production by using cheaper models and to invest in development. In the same episode, Parakhin described how Shopify built a prediction system to help merchants be more successful.